The `supplier-quote-request` skill in Anthropic's Claude for Manufacturing plugin has Claude total a part's usage in code when preparing a supplier quote request. Four values are each computed over the rows: units consumed, number of purchase orders, number of receipts, and the window they span. Each is then listed in the figures block, defined in the plugin's `shared/computed-figures.md`, with its filter and its as-of date. The skill gives this reason: "A supplier prices against this number; it is not one to retype."